Suppose a Claude Ultra plan renews on the 18th of each month. Its included Claude API credits refresh on that billing cycle, but the linked Console organization's spending total for its monthly spend cap starts over on the 1st, since spend caps follow the calendar month. Annual plans get their credits monthly instead. Usage funded by the included credits of a Max, Ultra, or Team plan still adds to that capped total, and the credits leave rate limits and spend limits working as before.